An appliance-repair company has two dashboards for its Claude Opus 5 scheduling and support agent, one for spend and one for wrong answers. Both are red. The prompt dates from an older model, and the developer wants to know which lines feed which dashboard.

Anthropic measured legacy prompt patterns one at a time on a support-desk evaluation with Claude Opus 5, and they fell into two groups.

**Costs money.** These are instructions the model follows too literally. Removing "verify twice" cut the cost per ticket, and removing "be maximally thorough" cut it almost as much.

**Costs accuracy.** This is text that no longer fits the model. A retired thinking setting, contradictory rules, and a hand-rolled scratchpad that conflicts with the model's own thinking each restored accuracy when removed.

Claude Code's `/claude-api prompt-audit` command reads prompts and request code, reports what was written for a different model, and proposes a diff.